A Markdown file export is an optional extra when moving memory from another AI service to Claude. If the current service supports generating files, the person can ask it to export their memory as a Markdown file and save that copy for their records. The import into Claude itself is done by pasting the exported text into the text box of Claude's memory import flow.